Before Claude can query tables, search documents or run functions in a Databricks workspace, the connection has to be authenticated. For people using Claude.ai or Claude Desktop, the Databricks connectors handle that step via OAuth. When the user signs in with their own Databricks account, Claude is limited to what that account may use in Unity Catalog.